**Q: One of our power users says he can turn on developer mode in Claude Desktop and edit the Claude for Government connection, even though we pushed a profile. Is he right?**

No. A device becomes managed once its configuration profile sets `bootstrapUrl` (the address of Claude for Government), `disableDeploymentModeChooser` (which hides the claude.ai sign-in option), or any other key apart from the few that Claude Desktop exempts. On a managed device, the in-app configuration window is read-only, and the app ignores any configuration that was saved in that window.

Developer mode does not change this. With it turned on, your user can view the connection in the configuration window, but he cannot change it.